Full non-text files and organization settings are examples of the richer data you can collect about Claude activity after the fact, and Anthropic's Compliance API is where they come from. Retrieval after the fact cannot block a prompt, though. Denying one in real time takes an inline step in which your organization's AI security server receives every governed prompt before inference. That inline feature is inference hooks.